Ivan built a button for Claude Code that tells Claude "the staging build just failed." The message sat waiting until Claude finished its whole turn, by which time Claude had moved far past the breakage.

His button lives in a mod, plugin code that calls Claude Code's `$` API, and it sends text with `$.prompt.submit`. Claude Code 2.1.333 (November 30, 2026) added `wait: false` to that call. With it, the prompt enters the running turn at its next step instead of waiting for the turn to end.

The release also added `consent` to `$.prompt.submit`, along with `next.origin.isByPerson`. A prompt sent in answer to the user's press, typed command or answer counts as a turn the user started. Ivan's prompt follows a button press, so it fits that case.